After defining an outcome (a graded goal) in a Claude Managed Agents beta session, no kickoff message is normally needed, and sending a `user.message` to get things going is a mistake. Receipt of the outcome event is itself the trigger for work. The agent takes its task, for example "Build a DCF model for Costco in .xlsx", from the `description` string of the `user.define_outcome` event.